**Q: Most of our tests reach into internals and won't survive a port. What does the Claude Code Migration Kit have us do then?**

Build the judge first. In Anthropic's Claude Code Migration Kit, the judge runs against both old and new code through the public surface and gives the migration its exit condition. If too few tests survive to serve as that judge, `prompts/00-feasibility.md` requires the feasibility verdict to name "build the judge first" as a pre-Step-1 task.

That task uses `prompts/00b-judge-setup.md`, run between the feasibility gate and Step 1 of the kit's six-step process. The verdict must also sketch the parity scenarios to check against the old code, and that sketch is the seed for the judge-setup prompt.